**I'm new to this and curious which tools the Honeybadger plugin gives Claude for pulling information out of my account. What are they called?**

The retrieval tools listed for the Honeybadger plugin in the Claude marketplace all begin with `get_`. They include `get_alarm` and `get_alarm_history` for alarms, `get_check_in` for check-ins, `get_dashboard` for dashboards, and `get_deploy` for deploys. Three of them concern faults: `get_fault`, `get_fault_comment` and `get_fault_counts`. The plugin is Honeybadger's official MCP server, which Honeybadger describes as giving an AI assistant the production context it needs to debug issues. These eight `get_` tools appear in the listing's tool list alongside the plugin's create and delete tools.